A VS Code user who needed to review Claude Code's permission rules, or to add one or take one out, got a place to do so in the extension on September 11, 2026. Changes were limited to user, project, and local settings, so managed rules, session-only rules, and startup-option rules could not be altered there. Claude Code 2.1.269 shipped this as the Permission rules dialog.